Listing tasks and creating a new task are done on the same path in the Zoom Tasks API, with only the HTTP method changing. To list tasks, an integration calls `GET /tasks/items`, whose OpenAPI operation ID is `getMyTasks`. To create one, it calls `POST /tasks/items`, identified as `createTask`. Both paths sit under the base URL `https://api.zoom.us/v2`, as recorded in the Tasks reference of the partner-built Zoom plugin for Claude.